**Subagents, workflow agents, and teammates in Claude Code usage**

Subagents, the agents spawned by a dynamic workflow, and agent team teammates each send their own requests in Claude Code. Subagent and workflow agent requests come on top of the main conversation's, and a teammate keeps sending requests while it works. Together they can push usage in a long session above what your activity suggests. The attribution breakdown shows the subagent share.